Hugo, who manages tooling for a translation bureau, tries to switch a disabled Claude API key back on and gets an HTTP 400 in return. He rereads his URL several times looking for a typo and finds none.

Two specific failures of the Enable API Key endpoint (`POST /v1/organizations/api_keys/{api_key_id}/enable`, part of the Claude API's beta organization API) use HTTP status 400: `org_api_key_limit_exceeded` and `workspace_api_key_limit_exceeded`. The status alone does not tell them apart.

Hugo should open the response body and read `error.details.error_code`, the field where the endpoint puts its specific codes. If his script handles errors, it can match on those two exact strings and report which one came back. The endpoint can also return the general Claude API HTTP errors, so the script should handle responses that carry neither code.